# Four wrong assumptions about Claude's async tools

Async tools let an application keep a slow tool call running in the background while its conversation with Claude continues over the Messages API. They work only on models that support them. Developers who come from ordinary tool use often bring the following assumptions with them.

**"The SDK's tool runner will manage this for me."** The tool runner doesn't support async tools. You write a loop that calls the Messages API directly. That loop runs slow tools in the background, answers Claude's calls to the wait tool, sends late results, and ends each call that it stops.

**"A background tool needs a special definition."** In Anthropic's Python example, the slow tool is declared like any other custom tool:

```python
{
    "name": "run_tests",
    "description": "Run the test suite of one package. A run takes minutes.",
    "input_schema": {
        "type": "object",
        "properties": {
            "package": {"type": "string", "description": "The name of the package"}
        },
        "required": ["package"],
    },
}
```

The quick tool, `list_packages`, has the same three keys. It takes no input, so its schema is `{"type": "object", "properties": {}}`, and the loop answers it right away.

**"The default retry setting is enough."** The SDK retries a failed request 2 times by default. The example raises that number with `anthropic.Anthropic(max_retries=10)`, so that a short API overload doesn't end the loop while a call is still running.

**"I can pass my own tool's output along unchanged."** Real output, such as what a test run prints, is untrusted. Escape its angle brackets before it becomes the `content` of a `tool_result`. The example returns a fixed summary string in place of real output, and a comment in the code marks where the escaping belongs.